The owner of a small online shop asks Claude to update product listings through his browser. Claude's actions on the page don't come out right, and he ends up redoing the edits himself. His Chrome has gone without updates for a while and carries a dozen add-ons.

When actions in Claude in Chrome aren't working correctly, there are three things to try. He should first make sure he is running the latest version of Chrome. Next, he should disable other extensions that might interfere with webpage interaction, which matters given how many he has installed. He can also refresh the page and start the task again.

Claude in Chrome is Anthropic's browser extension for paid plans: Pro, Max, Ultra, Team, and Enterprise.